**A Skill that has only ever had one user**

Blind spots can remain in an Agent Skill that has been exercised solely by the person who wrote it. Colleagues can expose them. Hand the Skill over, watch it being used, and find out whether it triggers at the expected moments, whether its instructions read clearly, and whether anything has been left out. Folding those responses back into the Skill completes the practice called gathering team feedback.